**Packaging and listing a plugin for HTTPS distribution**

Preparing a plugin for an HTTPS-hosted marketplace in Claude Desktop on 3P starts with a zip that has the plugin and its `.claude-plugin/plugin.json` at the top level. The administrator then records the download address and the zip's 64-character hex SHA-256 digest in the plugin's `marketplace.json` entry:

```json
"source": {
  "source": "archive",
  "url": "https://plugins.acme.example.com/claude/expense-policy-1.3.0.zip",
  "sha256": "<SHA-256 of the zip>"
}
```

The address goes in `url`, the digest goes in `sha256`, and the source type is `"archive"`.